**HubSpot `emails` object**

The `emails` object is one of the engagement types in HubSpot's CRM, handled through the generic v3 path `/crm/v3/objects/emails`. Its key properties, as given by the HubSpot CRM API reference in the `hubspot` plugin of anthropics/claude-tag-plugins, are `hs_email_subject`, `hs_email_text`, `hs_email_html`, `hs_email_direction`, `hs_email_status` and `hs_timestamp`. Creating an email record requires `hs_timestamp`, in ISO-8601 or epoch milliseconds.

```
GET /crm/v3/objects/emails/{id}?properties=hs_email_subject,hs_email_text,hs_email_html,hs_email_direction,hs_email_status,hs_timestamp
```